**How long Glob and Grep searches may run**

Twenty seconds is the default time limit for a Glob or Grep tool search in Claude Code on most platforms, and WSL gets 60 seconds. A single environment variable changes the limit for both search tools: `CLAUDE_CODE_GLOB_TIMEOUT_SECONDS`, whose value is a number of seconds. Placing it under the `env` key of a `settings.json` file applies it every time `claude` runs.

```json
{
  "env": {
    "CLAUDE_CODE_GLOB_TIMEOUT_SECONDS": "90"
  }
}
```